So that nobody alters the review workflow or the crew's own code without its owners, a repository running Claude's pull request review crew (`pr-review-crew` in anthropics/claude-quickstarts) lists `.github/` and `tools/pr-crew/` in `CODEOWNERS` and enables "Require review from Code Owners". It also names its `reviewers` by GitHub login and sets `mode = "enforce"` in the `crew.toml` kept on the default branch. Both steps belong to setting up enforce mode, the mode in which the crew asks for reviewers and sets its people check.